An insurance claims triage agent accumulates long tool outputs, and its developer wrote a function that deletes the oldest messages when the history grows. The team wants something sturdier.

The tool runner, the beta helper in the Claude API SDKs that loops through tool calls, supports compaction, which shortens a long history. It comes in two kinds. With compaction at a token threshold, the API summarizes the conversation once it reaches a threshold that you can set. With compaction on demand, your code chooses the moment, for example after each claim closes.

The team has to pick one per runner. Threshold compaction is configured by a `compact_20260112` entry in the runner's `context_management` parameter, and while that entry is present the runner can't compact on demand.